# Alert definitions, live state and history in Grafana's HTTP API

Grafana spreads its alerting data over several families of endpoints, and the grafana-api skill's endpoint reference (grafana plugin, anthropics/claude-tag-plugins) describes each one separately.

**Definitions.** The paths under `/api/v1/provisioning/alert-rules` manage the definitions of Grafana-managed rules. A `GET` on the collection lists all rules, a `POST` adds one, and `GET`, `PUT` or `DELETE` on `.../alert-rules/{uid}` acts on a single rule. Live state is absent from all of them.

**Current state.** The question of what is firing right now is answered by read-only, Prometheus-compatible endpoints. `GET /api/prometheus/grafana/api/v1/rules` returns groups and their rules, each with a `state` of `firing`, `pending` or `inactive`, plus `health`, `lastEvaluation` and a per-instance `alerts[]` array. It accepts `dashboard_uid`, `panel_id`, `rule_name` and a repeatable `state`. For a flat list of active alert instances there is `GET /api/prometheus/grafana/api/v1/alerts`. Putting a datasource UID in place of `grafana` reads an external Alertmanager or Prometheus.

**History.** Past state changes come from `GET /api/v1/rules/history`. Its `from` and `to` parameters are unix seconds, and it also takes `ruleUID` and `labels_<name>`.

**The Alertmanager view.** A fourth family lives under `/api/alertmanager/{am}/api/v2/`, where `{am}` is `grafana` for the built-in Alertmanager or the datasource UID of an external one. Its `alerts` path lists active alerts, with the parameters `silenced`, `inhibited`, `active` and `filter`, which takes a matcher such as `alertname="X"`. The `alerts/groups` path groups alerts per notification policy, and `status` returns the Alertmanager's config and version.